**Code review: enabling async tools in a Claude Managed Agents billing assistant**

The pull request adds one field to the request that creates a session:

```json
{
  "async_tools": {"type": "enabled"}
}
```

Author's description: "Refunds are slow, so this lets the agent keep chatting while they process. The agent uses `claude-mythos-5-1`, and we call it through Claude Platform on AWS. The client needs no changes."

**Comment 1, approved.** The field and value are right. Async tools let the agent work and reply while its tool calls run, and the setting applies to one session, chosen at creation. Every code path that creates a session needs the field if that session should use the feature.

**Comment 2, please confirm.** The feature is in beta, so the request needs the beta header `managed-agents-2026-04-01`. The diff doesn't show it.

**Comment 3, blocking.** Claude Platform on AWS offers the beta, as do the Claude API and Claude Models on Google Cloud (Anthropic managed), but its model list has no Claude Mythos models. On AWS, choose from Claude Fable 5.2, 5.1 or 5; Claude Opus 5.6, 5.5, 5 or 4.8; Claude Sonnet 5.6, 5.5 or 5; or Claude Haiku 5.5. The Claude API and Google Cloud lists include `claude-mythos-5-2`, `claude-mythos-5-1` and `claude-mythos-5`.

**Comment 4, blocking.** "No client changes" is an assumption that needs checking. A call waits on our application while it needs a confirmation or a result from us, and the client has to answer each such call when its event arrives. An existing client might need an update to do that.

**Comment 5, blocking.** A refund moves money. Planning for safe use should come before the build, and it matters most for tools that take a risky step such as a payment or a deploy.